**Making your standards stick in Claude Cowork**

Once a task such as an interview debrief brief has been refined to suit your team, those refinements can carry into later runs. A short conversation with Claude Cowork is enough: tell it "Make what we've done in this task so far into a skill, or edit the /recruiting-pipeline skill with my feedback." The result is either a new skill of your own or a customized version of the plugin skill, which was only ever a base to build on.